**A follow-up request is rejected after browser calls**

If Claude makes three browser use tool calls in a turn and your application answers only two, the Claude API refuses the following request. No call may go without a reply. The replies travel together in a fresh `user` message, with exactly one for each `tool_use` block. Each reply points to its call by placing that block's `id` in `tool_use_id`, and repeats the block's `toolset_name`, which is `"browser"` for these calls. These replies are `tool_result` blocks.